To ask Claude Sonnet 5.6 for a weather lookup through the Python SDK, name the tool in the user message and turn on strict tool use:

```python
client.messages.create(
    model="claude-sonnet-5-6",
    max_tokens=1024,
    tools=[{**tool, "strict": True} for tool in tools],
    tool_choice={"type": "auto"},
    messages=[{"role": "user", "content": "What's the weather in Paris? Use the get_weather tool."}],
)
```

Thinking counts toward `max_tokens`, so the response may end ahead of the tool call unless your own request leaves room for thinking and sets an effort level. This pattern stands in for `tool_choice={"type": "tool", "name": "get_weather"}`, which returns a 400 error on this model.